**Why 2.1.287 is the minimum for the Blast Radius mod**

Mods, which are Claude Code plugins with a hooks module, load by default in Claude Code 2.1.287 or later. That version is the stated requirement for Blast Radius, the command-holding mod in anthropics/claude-code-playground. Two earlier version numbers also appear in its README, and they mean different things: 2.1.280 is the release the mod was built and tested on, while 2.1.285 is the release on which `claude plugin validate` passes.